A serif header in Cambria, Bookman Old Style or Century Schoolbook over a sans body in Calibri or Arial gives a slide visual contrast while keeping text overflow checks reliable. All five fonts, along with Times New Roman and Courier New, ship with Office and keep their true widths when slides are previewed in LibreOffice for QA, which suits them to body text and anywhere fit matters. These seven are the "safe fonts" named in the pptx skill, Anthropic's PowerPoint instructions for Claude in the anthropics/skills GitHub repository.